**How many labels can we block in Claude, and why is the one I just created missing from the list?**

Sensitivity label blocking (beta, Enterprise plans) allows up to 48 Microsoft Purview labels in each Microsoft Entra tenant. The count covers every Claude organization connected to that tenant, so organizations on the same tenant share the limit. A new label can take time to appear. If one is missing, sign in to Microsoft again to refresh the list.

To add labels, open "Blocked sensitivity labels" under Organization settings > Data and privacy, click "Add labels," search for and select each label, then click the button that adds them. To stop blocking a label, remove it on the same page.